**The "/" and "+" controls for plugin skills in Claude**

Typing "/" or clicking the "+" button shows the skills available from the plugins a user has added to Claude. Both controls work in chat and in Claude Cowork, and clicking any skill shows its details. Cowork adds another option: a plugin's command can be run by typing it in this form.

```
/plugin-name:command
```